A real estate agent has two generated clips of a presenter introducing a listing and needs them as one file. She fears that stitching will blur the picture. The QuickDesign CLI skill, in the claude-plugins-community repository's `quickdesign` plugin, joins segments with ffmpeg's concat demuxer, which reads a text file listing the inputs in order.

```bash
printf "file 'seg1.mp4'\nfile 'seg2.mp4'\n" > /tmp/concat.txt
ffmpeg -y -f concat -safe 0 -i /tmp/concat.txt -c copy final.mp4
```

The first command writes `/tmp/concat.txt` with one line per clip, such as `file 'seg1.mp4'`. The second joins those clips into `final.mp4`. The skill describes this step as mux-only: with `-c copy` the streams are copied into one file, so there is no quality loss. In the multi-segment Seedance 2.0 R2V workflow, concat comes after all segments are generated.